**Onboarding first-time users of a slash command**

Someone running a marketplace slash command in Claude Code for the first time can be greeted with a welcome, a brief explanation of the command's purpose, setup notes and a quick start like this one, where `/command` stands for the command's name:

```markdown
QUICK START:
1. Basic usage: /command [arg]
2. For help: /command help
3. Examples: /command examples
```

The greeting appears when the test `if [ ! -f ".claude/command-initialized" ]` finds no marker file; the command then creates that marker and proceeds. The template declares `allowed-tools: Read, Write` and is the first-run experience in `marketplace-considerations.md`, from the command-development skill in anthropics/claude-plugins-official.